**How skills are named in Claude Enterprise usage analytics**

Get Skill Usage (`GET /v1/organizations/analytics/skills`) is a beta analytics endpoint for organizations on a Claude Enterprise plan. Each row it returns describes one skill and has two naming fields.

The first, `skill_name`, is a string that is always present. It is not always readable, however. For user and organization skill types, and for skills delivered by plugins, usage reports generally withhold the names that people gave them, so `skill_name` can hold an opaque skill id. The second field, `skill_display_name`, is a string or null and supplies a human-readable name where one can be resolved.

Resolution succeeds for skills shared with the organization and for skills that come from the organization's own plugins, meaning its plugin marketplaces and its library. Plugin skill names appear with the 'plugin:' prefix removed. The bucket row whose name is literally 'unknown' always receives the label 'Unknown skill'.

Members' own skills are treated differently. A private skill or a personal-plugin skill has a null display name, because those names are not disclosed to holders of an analytics key. One exception applies: if the owner used the skill from Claude Code or Cowork during the requested period, the row shows the name that the client reported at the time.

Four further situations produce null:

1. The skill is an Anthropic-provided plugin skill, which is not resolved.
2. The name of an organization skill or plugin can no longer be found, for example after deletion.
3. `skill_name` is already a display name.
4. Display-name resolution is not enabled for the organization.